The `cold-start-interview` skill of Anthropic's ai-governance-legal plugin (claude-for-legal repository) requires a review step before the practice profile is written. Claude is told to list any questions that were skipped or answered with placeholders and to say: "Before I write your configuration, here's what's still open: [list]. Want to fill any of these now, or leave them as placeholders?" It must then wait for the answer. The skill forbids writing a profile with silent gaps.